Report it and carry on: this is how a Java client treats an error event in the middle of a Claude Managed Agents session. Leaving the stream at that point risks walking away from a session whose work is still open. The exits stay with the terminated status and with an idle status that needs no action from the client. In the Anthropic Java SDK, under `client.beta()`, the check that detects the error event is `isSessionError()`.

```java
if (event.isSessionError()) {
    System.out.println("\n[Error]");
    continue;
}
```